**`compare.py` on the development cases in `modernize-verify`**

`compare.py` is the Code Modernization plugin script that `/code-modernization:modernize-verify` runs when `analysis/$system/equivalence/cases.json` exists (`$system` is the system's name). Claude first re-runs the new side, whose script is named by `new.command` when one was recorded, and then runs:

```
python3 "${CLAUDE_PLUGIN_ROOT}/scripts/compare.py" analysis/$system/equivalence/cases.json --out analysis/$system/EQUIVALENCE.json
```

With several modules, each keeps its `cases.json` and `fresh-cases.json` in `analysis/$system/equivalence/<module>/`, and the script runs on each. The `--out` file only feeds the report, because the proof pack, the scripted verification that gives the verdicts, judges the cases files itself.